"What happens if Claude's answer never comes back?" asks a reviewer looking over a script that drafts audio-guide text for a science museum. The script sets no limits of its own and waits for each complete reply.

The Anthropic Python SDK has a built-in answer. A non-streaming request, one that returns the whole message at once, times out after 10 minutes by default. A timed-out request is retried twice by default, so the script can wait well past a single 10-minute limit. The exception raised on timeout is `APITimeoutError`, a subclass of `APIConnectionError`, and its `__cause__` holds the underlying exception.

```python
import anthropic

client = anthropic.Anthropic()
try:
    message = client.messages.create(
        max_tokens=1024,
        messages=[{"role": "user", "content": "Describe the pendulum exhibit."}],
        model="claude-opus-5-6",
    )
except anthropic.APITimeoutError as error:
    print(error.__cause__)
```

The `timeout` and `max_retries` options change these two defaults.